**Reading Bronze, Silver, Gold, and Platinum**

Before year-end, retired teacher Walter wants to choose three charities to support. The results Claude gave him carry metal-named labels, and he isn't sure which label means he will find financial figures.

Those labels are Candid's seals of transparency, and the Candid connector (in beta, for all paid Claude plans) lets Claude filter on them. There are four levels:

- **Platinum:** the most comprehensive information, including impact metrics
- **Gold:** detailed financials and demographics
- **Silver:** program information and organizational details
- **Bronze:** basic core organization information

Gold is the level described by detailed financials, and Platinum is the one to request for impact metrics. Walter can name the level in his prompt, for instance "Healthcare nonprofits in Texas with Platinum transparency seals."